**I got an `applicationToken` from the AWS CLI while requesting Bedrock ZDR, but a colleague is the admin who accepts Anthropic's terms. Can I drop the token in our team channel for her to use tomorrow?**

Tomorrow is too late, and the link that carries the token should be sent as a secret. Insert the token here and get it to the admin, keeping in mind that it works for one hour:

```text
https://portal.anthropic.com/partner-login/aws#applicationToken=<application token>
```

To finish this part of zero data retention (ZDR) setup for end customers on Amazon Bedrock, she also needs the AWS account ID, the organization she should sign in to, and the instructions for linking the account and accepting the terms.